**What a Kubernetes pod declares to reach the Claude API through federation**

To authenticate to the Claude API with its projected service account token, a Kubernetes pod supplies the token's location and four identifiers. This method is Workload Identity Federation, and each setting is an environment variable in the pod spec. The token's file path, for example `/var/run/secrets/anthropic.com/token`, goes in `ANTHROPIC_IDENTITY_TOKEN_FILE`. The `fdrl_...` rule ID belongs in `ANTHROPIC_FEDERATION_RULE_ID`, the organization's ID in `ANTHROPIC_ORGANIZATION_ID`, and the `svac_...` ID in `ANTHROPIC_SERVICE_ACCOUNT_ID`. A `wrkspc_...` ID goes in `ANTHROPIC_WORKSPACE_ID`, which is required when the federation rule covers multiple workspaces.